For watching a Claude Managed Agent live, the place to look is the Console. For a static picture of all the primitives an agent uses, Anthropic's launch-your-agent skill supplies a spec sheet that the founder never has to run. Claude Code authors it a single time once the interview is done and, after launch and each iteration, updates just the status pill, IDs, run-log rows and verdicts in place. The page is `agent-overview.html`, with `overview.css` copied alongside it.